Omar is opening a file for a new client and has just entered the client and the counterparty at intake. He assumes the software will warn him if his firm already acts for the other side. It will not. The matter-workspace skill in the privacy-legal plugin, from Anthropic's claude-for-legal repository, lists running a conflicts check among the things it does not do.

The skill's position is that conflicts are the practitioner's or the firm's job. When Omar runs `/privacy-legal:matter-workspace new <slug>`, the intake interview asks for the client, counterparty, matter type, confidentiality level, key facts, overrides and related matters, and it captures what he declares. The skill is a thin file-management layer for keeping matters separate, so Omar or his firm still has to carry out the conflicts check.